**Q: When my main model is overloaded, can Claude Code switch to a backup by itself?**

It can. Claude Code 2.1.166 added the `fallbackModel` setting, which configures up to three fallback models. They are tried in order when the primary model is overloaded or unavailable. The same release made the `--fallback-model` flag also apply to interactive sessions.

Version 2.1.166 added one further retry: when the API rejects a turn with an unexpected non-retryable error, Claude Code retries that turn once on the fallback model. Four kinds of error are excluded and still surface immediately: auth, rate-limit, request-size and transport errors.